**From document ID to processed content in the MCP course CLI**

In the example CLI of Claude Academy's Introduction to Model Context Protocol (MCP) course, Claude obtains a document's content through the tools available to it. What it receives first is a complete prompt that combines formatting instructions with the ID of the document, such as `plan.md`; fetching and processing the content come afterward. This sequence begins when the user picks a document for the MCP server's "format" prompt.